`/v1/organizations/workspaces` is the base path for workspace management on Claude Platform on AWS, and each route beneath it maps to one IAM action:

```text
POST /v1/organizations/workspaces               CreateWorkspace
GET  /v1/organizations/workspaces               ListWorkspaces
GET  /v1/organizations/workspaces/{id}          GetWorkspace
POST /v1/organizations/workspaces/{id}          UpdateWorkspace
POST /v1/organizations/workspaces/{id}/archive  ArchiveWorkspace
```

The list has no `DELETE` route. Workspaces can be archived, but the platform does not support hard deletion of them.